**Why did you want thinking off? Matching the goal on always-on models**

Wanting to disable thinking can come from spend, speed, or a wish not to see the thinking text. On Claude models where thinking is always on, the Claude API won't disable it, but each goal has an answer. Hiding the text takes no work: it is already left out by default. Cost and latency come down with a lower effort level, and the setting that minimizes thinking is `output_config.effort` with the value `low`.